**Q: How should my analysis agent lay out its report if I follow Anthropic's plugin-dev template?**

The analysis agent template in plugin-dev's system-prompt-design.md reference, kept in the claude-plugins-official repository, starts the report with a Summary of 2-3 sentences. After that come headings for Critical Issues, Major Issues, Minor Issues and Recommendations, in that order. Each critical issue is one bullet with three parts separated by dashes: the file:line location, a description of the issue, and the recommendation. The output format reads:

```markdown
## Summary
[2-3 sentence overview]

## Critical Issues
- [file:line] - [Issue description] - [Recommendation]

## Major Issues
[...]

## Minor Issues
[...]

## Recommendations
[...]
```